An insect-identification course builds answer keys with Claude Opus 4.5 and has been hunting for the chosen letter inside sentences of explanation. A prefill, meaning an `assistant` message placed last for Claude to continue, makes the letter come first. With the Python SDK:

```python
message = anthropic.Anthropic().messages.create(
    model="claude-opus-4-5-20251101",
    max_tokens=1,
    messages=[
        {
            "role": "user",
            "content": "What is Latin for ant? (A) Apoidea, (B) Rhopalocera, (C) Formicidae",
        },
        {"role": "assistant", "content": "The answer is ("},
    ],
)
```

The prefilled words break off just where the letter belongs, so the Messages API returns `C`. Capping output at one token fits a single letter only, and it makes `stop_reason` read `max_tokens`. Any longer answer needs a larger limit.

Claude Opus 4.5 is deprecated on Anthropic-operated platforms, and its recommended replacement doesn't accept a prefill.